**`user.tool_confirmation` in async tools sessions**

`user.tool_confirmation` delivers the client's decision on a tool call that needs review in a Claude Managed Agents (beta) session with async tools. It answers `agent.tool_use`, `agent.mcp_tool_use` or `agent.custom_tool_use` events whose `evaluated_permission` is `ask`. That field is spelled `evaluatedPermission` in Java and PHP and `EvaluatedPermission` in C# and Go. While the review is in progress, the client keeps reading the event stream.